Friday afternoon is blocked off for moving a brewery's tasting-note generator away from a stored Claude API key. The developer wants a checklist on Thursday so that nothing missing stalls the work.

The feature for the move is Workload Identity Federation, which authenticates a workload with short-lived tokens based on a JWT from your own identity provider. Three things must be in place before configuring it:

- **Role:** the admin role in the Anthropic organization.
- **Provider:** an OIDC-capable identity provider with a reachable JWKS endpoint, where Anthropic fetches the public keys that verify JWT signatures. For an air-gapped cluster, a JWKS document that you can paste takes its place.
- **Workload:** the generator must be able to obtain an identity token from that provider.

If the developer lacks the admin role, that is the item to arrange first. These prerequisites apply to workloads that call the Claude API directly.